The Managed Agents beta header, `managed-agents-2026-04-01`, is also the header that dynamic workflows require. Dynamic workflows are the part of Claude Managed Agents that lets an agent write a program to run many agents and start runs of that program, and they are in beta on every model. No separate beta header specific to workflows is listed as required.